**Questions and answers: availability, retention and the compiled schema**

*Where can Claude's structured outputs be used?*
The feature, which constrains a response or a tool's input to a JSON schema, is stable on the Claude API, Amazon Bedrock (bedrock-runtime included), Claude Platform on AWS, Claude Models on Google Cloud in both its Anthropic managed and Google managed forms, and Microsoft Foundry.

*Is it eligible for zero data retention (ZDR)?*
Its eligibility is qualified, and restrictions apply to Covered Models. Your prompts are not stored, and neither are Claude's outputs. The JSON schema is the only thing cached, and it is kept for up to 24 hours since its last use.

*Does strict tool use follow different retention terms?*
No. Tools marked `strict: true` go through the same grammar pipeline as JSON outputs, so the same terms cover them.

*Why did a request fail with 529 when Claude had not started?*
The API compiles a JSON output schema, and during compilation it can return a 429 or a 529 error. The recommended response to both is to retry later.

*Is a 400 error about the schema handled in the same way?*
It is not, because a 400 rejection calls for a change to the schema. Take out unsupported features and whichever nonstandard keyword the error names. Where the schema uses unsupported constraints, most SDK helpers are able to transform it.